**How do I remove an email domain from our Claude organization?**

*A while back I added a partner company's domain to our Claude Enterprise organization, and that project has wrapped up. I only see a way to add domains. How do I take one off the allowed list?*

Removal happens in the same place as adding. As an Owner of a Claude Team or Enterprise organization, click "Add or edit domains" under Domains to open the "Update organization email domains" modal. Find the domain you no longer want and click the trash can icon to its right.

Removing domains is an Owner action, so if you have another role, ask an Owner to do it.